**Claude Code's reviewer keeps catching the same mistake, session after session. I fix it each time. Is there a way to tell Claude about it up front?**

Write it down as a rule. When `/code-review` flags the same issue a few times, it can be worth adding a rule about it to `CLAUDE.md`, the file Claude reads at the start of every session in Claude Code.

For example, if several reviews have flagged URLs written straight into the code, you could add a rule telling Claude not to hard-code URLs. Claude then has that instruction when the session begins, before it writes any code. The signal for adding a rule is repetition: the same finding showing up a few times.